A QA engineer at a small travel-booking company keeps a hand-written loop that passes Claude's requests to a test browser and sends the results back. She wonders whether she still has to maintain that plumbing herself.

Anthropic's Claude changelog entry of October 7, 2026 speaks to her question. It announced that the Python and TypeScript SDKs now run the tool loop for browser use and computer use, which are the tools through which Claude works with a browser or a desktop. The entry lists the account type as API and labels the feature beta.

Her team works in Python through an API account, so the change applies to her. She can move the loop into the SDK, keeping in mind that the feature was released in beta.